On Monday, a developer at a video game studio pasted a link into a ticket. It came from the vendor of the studio's Claude-based localization tool, which had asked the studio to apply to Anthropic. By Thursday, legal and finance had sent their answers, but the link was long past its life.

A vendor's link opens the Verification Portal, Anthropic's site for applying to programs, where a company applies for zero data retention or Enterprise Frontier Safeguards (EFS, in beta). It lasts only about an hour, so saving it for later doesn't work. The studio should collect its details first, such as its legal name, registration details, a public finance figure, cloud account IDs and a security contact reachable 24/7. Once those are in hand, the developer asks the vendor for a new link and opens it right away.